**Q: I've been using `includeCoAuthoredBy` to control the Claude byline on my commits. Is that still the setting to use in Claude Code?**

It has been deprecated. Claude Code 2.0.62, released December 9, 2025, added the `attribution` setting and deprecated `includeCoAuthoredBy` with it. The `attribution` setting customizes the bylines on commits and on pull requests, so that is the one to move to.

If you also noticed the wording of the byline change around that time, an earlier release explains it. Claude Code 2.0.60, from December 6, 2025, added the model name to "Co-Authored-By" commit messages.